Twenty years of security experience was what it once took to understand the list of results that Stairwell produced, and everyone else needed training and time to digest it, according to Ben Smith. He framed the cybersecurity company's use of Claude as "not about saving time but making the tool accessible to a wider audience." Smith was quoted as Stairwell's VP of Engineering in Anthropic's case study.